**Version 0.92.0 and 0.93.0 of the Anthropic Python SDK**

Version 0.92.0 of the Anthropic Python SDK (anthropics/anthropic-sdk-python), released on 2026-04-08, added API support for Claude Managed Agents. One day later, on 2026-04-09, version 0.93.0 added the advisor tool, which arrived as a beta feature. The two releases were consecutive, and each carried that one feature. A Python project pinned to 0.92.0 therefore has Claude Managed Agents support but lacks the beta advisor tool, while a project on 0.93.0 has both.